**Asking the git host what it already has**

Wen maintains a large game-engine repository and has been adding a git setting to every build image so that git checks with the server before bundling commits for a push. Now that her studio runs Claude Code sessions on its own runners, she is about to add the same line to that image.

She can skip it if the runner starts with `--configure-git`. In a Claude Code self-hosted environment (public beta on Team and Enterprise plans), the runner is the process that executes cloud sessions in your network, and this flag makes it write global git config at startup. On Claude Code v2.1.257 or later, that config includes:

```
push.negotiate = true
```

With the setting on, git asks the git host which commits it already has before packing a push. Wen should confirm the runner is at least v2.1.257.